# Linked and Embedded Resources in MCP Tool Results: A Comparison

A tool on an MCP (Model Context Protocol) server is not limited to returning strings. The tool-design reference of the `build-mcp-server` skill, which ships in the `mcp-server-dev` plugin of anthropics/claude-plugins-official, lists five content types: `text`, `image`, `audio`, `resource_link` and embedded `resource`. The default is `text`, written as `{ type: "text", text: string }`. The last two types both identify content by a `uri`, and they differ in whether the content travels with the tool result.

| | `resource_link` | embedded `resource` |
|---|---|---|
| What it is | A pointer | The full content, inline |
| How the content arrives | The client fetches it later | It is in the tool result |
| Position of `uri` | Top level | Inside the nested `resource` object |
| Recommended when | The payload is large, or the client might not need it | The content is small and always needed |

A link has this shape, in which the question marks show that `name` and `description` are optional:

```
{ type: "resource_link", uri, name?, description? }
```

An embedded resource wraps its fields in a `resource` object, supplies the content as either `text` or `blob`, and states a `mimeType`:

```
{ type: "resource", resource: { uri, text|blob, mimeType } }
```

The two recommendations are not symmetrical. Either condition alone, large size or uncertain need, is a reason to link, which leaves the client to decide whether to fetch. Embedding is advised when both of its conditions hold: the content is small, and it is always needed.